**`Raster` in a Claude Code mod**

`Raster` is one of the elements from which a Claude Code mod draws its interface. It is a grid of colored character cells, and the terminal draws it. Typical uses are a heat map, a sparkline, or a game board. A small example is a grid of two rows of three `█` characters, colored green, amber, and red in the first row and green, green, and amber in the second.